Anthropic's Models API is the programmatic route to information about what a Claude model supports. Code can query it for the limits and capabilities of a model such as Claude Opus 5, whose Claude API ID is `claude-opus-5`. It is a different API from the Messages API and the Message Batches API, and it serves the purpose of looking up model details.